"Claude for Nonprofits: A Staff Guide to Making Claude Useful on Day One" is an Anthropic webinar that teaches nonprofit staff to give Claude their context a single time. Staff learn how to tell Claude once where their things live and how their organization writes, with the aim that the next draft begins from that context instead of a blank page. The webinar also explains what memory does and doesn't keep.